After a parking app retired its old maps vendor, a developer looped over Claude's host rules and swapped in the new vendor's address. Every rule accepted the edit except one, which also refused to be removed.

That rule is a read-only domain entry. Domain entries are a Bundle's rules for allowing or blocking hosts, and the Claude Tag API (a beta open only to Claude Enterprise organizations) calls them Bundle Domains in its messages. Any update or delete aimed at a read-only one fails with status `400`, code `domain_read_only`, and this text:

```text
the Bundle Domain is read-only
```

The loop can check `error.details.error_code` for that value and set the entry aside for a person. Editing or removing it happens in claude.ai, and the Anthropic account team handles an entry that isn't listed there.